While reviewing the memory store of a recipe-planning agent on Amazon Bedrock, Hana finds one saved version full of text that was pasted in by mistake. She knows the store's ID and the version's ID, and she asks which call acts on that one version instead of only reading it.

The beta Claude API reference for Amazon Bedrock lists Redact a Memory Version. Its method is POST, and its path is the version's own path followed by `/redact`:

```
POST /anthropic/v1/memory_stores/{memory_store_id}/memory_versions/{memory_version_id}/redact
```

Hana substitutes her two IDs for `{memory_store_id}` and `{memory_version_id}`. She needs to get both the method and the ending right. A GET on the path without `/redact` is a different operation, Retrieve a Memory Version. Among the three Memory Versions operations on Bedrock, redact is the only POST.